An accounting startup defines its bookkeeping agent as a file in its repository. The agent needs a skill that another team owns and uploads separately, so no local directory exists to point at. It also needs Anthropic's `xlsx` skill.

`ant apply`, the CLI command (version 1.30.0 or later) that syncs Claude API resources with files, handles both cases. For a resource that the project's files don't manage, the developer writes its ID in place of a relative path: a `skill_...` value for a skill, an `agent_...` value for an agent. Anything else goes to the API exactly as written, so the Anthropic skill can be listed in object form:

```markdown
---
name: Bookkeeper
model: claude-opus-5-6
skills:
  - {type: anthropic, skill_id: xlsx}
---

You reconcile monthly ledgers.
```

The other team's `skill_...` ID goes into the same `skills` list as one more entry.